Kofi spent a week writing a polished description and setup guide for his weather MCP server, and he publishes the same text on his own website. He worries that listing the server with Anthropic would mean handing over exclusive control of that writing, and wonders whether he could charge for its reuse. The Anthropic Software Directory Terms settle both points. Submitting grants Anthropic licenses to reproduce, display, and distribute descriptions of the software and its documentation, whether Kofi provides them or they are made available through the software, in connection with presenting it in Anthropic's Directories (its directories, repositories, surfaces, and similar offerings). The licenses are non-exclusive, so Anthropic does not become the only party entitled to use the text. They are also worldwide and royalty-free, meaning Anthropic owes Kofi no royalty for this use.